A business development associate forwards a condensed trial forecast to a colleague and complains that it uses statistical terms without defining any of them. He asks whether the definitions were lost by mistake.

Leaving them out is the instruction. The condense_part prompt of the Clinical Trial Forecast skill, in Anthropic's repository anthropics/life-sciences, has Claude write for a reader with a pharma development or biostatistics modelling background. It says that standard terms of the trade "need no explanation and should be used".

The prompt names its examples: responder difference in percentage points, non-responder imputation, estimand, co-primary, alpha allocation, attenuation, winner's curse, tetrachoric correlation, mixture prior, conditional power and Monte Carlo interval. The permission covers the field's shared vocabulary only. The simulation model's own private vocabulary, such as parameter ids and symbols, is barred from the text.